The flashcards skill of Anthropic's law-student plugin opens its statement of purpose with a contrast: "Outlines are for synthesis; flashcards are for memorization." It adds that the bar exam and most law school exams reward fast rule recall. To serve that need, the skill generates cards from a student's outline, notes or casebook excerpts, drills them with light spacing between reviews, and keeps track of what has stuck and what hasn't.